Restart a worker process in the middle of an agent run, and any history that lived only inside an SDK object disappears with it. The server's short-lived copy on the Claude Messages API is no substitute, since it is best-effort. Continuing after a restart requires a copy of every message saved by your own application. This caution applies to the SDK thread helper for message threads (beta), created in Python with `client.beta.messages.thread(...)`, which holds the conversation in memory only while the helper object exists.